Connecting an older on-prem SAP estate should be planned as a project rather than an afternoon's work. The routes available are RFC/BAPI or a read-only view of the database, which is why SAP ECC lands at Tier 3 or 4. Its counterpart S/4HANA lacks an official MCP for business data, so the path is OData services or BTP at Tier 3, possibly requiring a license tier for API access. Both ratings come from `known-systems.md` in the Claude for Manufacturing plugin.